# Upgrade guide: extending a classic-only project report

Many integrations with the Claude Enterprise Analytics API call just `/v1/organizations/analytics/apps/chat/projects`. That endpoint covers classic projects, which bundle chats. It does not count usage in the new projects experience, where each project is one ongoing conversation in which Claude coordinates related work and starts a thread per task. Classic figures can therefore shrink as people adopt the new experience.

**Add a second call.** Request `/v1/organizations/analytics/projects` as well. A given project ID shows up on only one of the two endpoints, so full coverage needs both.

**Adjust the row handling.** Rows from the new endpoint differ in these ways:

| Item | Classic endpoint | New projects endpoint |
| --- | --- | --- |
| `project_id` prefix | `claude_proj_` | `chan_` |
| Count field | `distinct_conversation_count` | `distinct_session_count` |

New rows also carry `project_status`, which is `active` or `archived`, or `null` once the project is deleted. Expect `project_name` to be `null` for private, deleted, and unnamed projects. This Python helper picks the count field from an already parsed row:

```python
def activity_count(row):
    if row["project_id"].startswith("chan_"):
        return row["distinct_session_count"]
    return row["distinct_conversation_count"]
```

**Plan for upgraded projects.** When a classic project is upgraded, the classic one is archived and keeps its chats, and a new project is created with a `chan_` ID of its own. What users think of as one project can then have a row on each endpoint under two different IDs. The API provides no field that connects them, so a combined total of distinct projects can count that work twice.